The operations lead at a furniture retailer wants to ask an assistant questions about the company's Neon database, but she only needs to look at things and would rather not grant the ability to change them. She wonders whether the level of access is up to her.

It is. The Neon connector is linked to Claude with OAuth, a sign-in method in which the user authorizes the connection, and during that authorization the user chooses between read-only and full access. She picks read-only, while a colleague who needs to make changes could pick full access on his own connection. The choice of access level comes with a standing instruction on Neon's listing in the Claude marketplace: "Always review and authorize actions before execution." That advice is given without any exception for either access level.